Pro and Team Standard subscribers got Sonnet as their Claude Code default until v2.1.280, when subscription plans and the Anthropic API switched to Opus 5.5 as the default model. In that release, Opus 5.5 also became the Opus alias target on four providers: Amazon Bedrock, Google Cloud's Agent Platform, Claude Platform on AWS, and the Anthropic API. The aliases updated were `default` and `opus`.